`data()` on the result of `client.beta().sessions().resources().list(session.id())` yields the resources attached to a Managed Agents session. In the Anthropic Java SDK, each entry is a discriminated union, a value that is one of several variants, because a session can hold files and GitHub repositories. Narrow the entry before reading `id()` and `_type()`: pair `isFile()` with `asFile()`, and `isGitHubRepository()` with `asGitHubRepository()`.

```java
var listed = client.beta().sessions().resources().list(session.id());
for (var entry : listed.data()) {
    if (entry.isFile()) {
        var fileResource = entry.asFile();
        System.out.println(fileResource.id() + " " + fileResource._type());
    } else if (entry.isGitHubRepository()) {
        var repoResource = entry.asGitHubRepository();
        System.out.println(repoResource.id() + " " + repoResource._type());
    }
}
```